Amazon Bedrock has its own identifier for Claude Opus 4.5, a deprecated model that retires on January 22, 2027:

```
global.anthropic.claude-opus-4-5-20251101-v1:0
```

This is a Bedrock-style model ID, and it is not the string used on the Claude API, where the ID is `claude-opus-4-5-20251101`. On Bedrock the model is served by the `bedrock-runtime` endpoint, which means calling it through the InvokeModel API or the Converse API.